An endpoint that sends the Claude API a request every minute or two, around the clock, never leaves a 5-minute gap. Its own traffic maintains the prompt cache: the opening request pays for the write, and the ones that follow read the entry. Adding a dedicated warming call would only buy one more cache write. Whenever requests are spaced within the cache's TTL (time to live), a developer can skip both the initial `max_tokens: 0` pre-warm and the scheduled re-warm.